**Fixing a flagged tool before submission**

A flag for a missing title or annotation during a Claude Connectors Directory submission has to be resolved on the MCP server itself, and before the connector is submitted. The developer portal pulls the server's tools, prompts, and resources in automatically and sorts them into read-only and write groups according to their annotations. The second step of the portal, named Tools, shows these groups and flags.